On a Windows device with moved or mounted profiles, an administrator needs to know which folder Claude Desktop 4.4212.0 or later searches for an OpenSSH client installed per user. The answer is `AppData\Local` under the user's profile folder. With every link and junction followed, the path in `sshClientPath` must resolve to a file in that folder of the signed-in user. Claude Desktop keeps to this location for SSH remote sessions even when a different folder is the target of the `LOCALAPPDATA` environment variable.